**Q: Help, my one-off scheduled task vanished from the Code tab in Claude Desktop on 3P after it ran. Was it deleted?**

It is hidden from the list. In Claude Desktop on third-party (3P), the **Scheduled** page in the Code tab leaves out a one-time task once that task has finished.

To see it again, open the sort menu on the Code tab's **Scheduled** page and select **Include completed**. The finished one-time task then appears in the list. The **Scheduled** page and the task's own page show the status of the latest run, so you can check how it went without opening the run.